`api_key_scope_missing`, `claude_tag_writes_not_enabled`, `compliance_configuration_restricted`, `organization_level_scoped_api_key_required` and `remote_sessions_not_enabled` are error codes of Claude Tag's Create Bundle Credential endpoint, and all five come with HTTP status 403. The endpoint is the beta call `POST /v1/organizations/claude_tag/bundles/{bundle_id}/credentials`, which adds a secret for an outside service to a Bundle. Each code is returned as the value of `error.details.error_code` in the response body.